**Do web lookups eat into my limit on free Claude? And does the limit come back once a day?**

They do count, and the reset isn't daily. Free Claude users have usage limits that reset every five hours. Two web features contribute to those limits: web search, where Claude searches the internet for current information, and web fetch, where Claude retrieves the content of a specific URL that you provide.

Web fetch deserves extra attention. A direct link to a long article brings the entire article into Claude's context window, which can consume a significant portion of a free account's usage limit.